**Half a second, written two ways**

A moment 500 milliseconds past the second renders differently depending on which timestamp of an Access Transparency event holds it. One field pads any nonzero microseconds to six digits (`.500000Z`) and shows no fraction otherwise. The other picks the shortest of zero, three, six, or nine digits that keeps its nanoseconds exact (`.500Z`). Both are RFC 3339 UTC with a `Z` suffix. This matters when re-deriving timestamps for the beta transparency log on the Claude Platform, whose entries copy all Activity Feed strings, `reason_code` included, byte for byte. The six-or-none field is `created_at`, and the variable one is `accessed_at`.